**Q: How do I tell from the Claude Compliance API when our MCP directory listing was published, and what it's called?**

Query the activity feed for the type `mcp_directory_server_published`. It records that the organization published its approved MCP (Model Context Protocol) directory listing.

```
GET /v1/compliance/activities?activity_types[]=mcp_directory_server_published
```

Two string fields describe the listing. `mcp_directory_server_id` identifies it, and `mcp_directory_server_name` gives its display name. The name is useful for readable output, because the created, updated and deleted activities for MCP directory listings carry the ID without a display name field. The activity also has an `actor` field and an optional `created_at` field, which you can use to place the publication in time.